**The `view` parameter on memory store endpoints**

`view` decides whether a `memory` or `memory_version` object returned by the Claude API's beta memory store endpoints includes its `content`. Retrieve operations default to `full`, while list, create and update operations default to `basic`. List Memory Versions therefore returns `content` as `null` unless the request passes `view=full`, which limits a page to 20 items at most.

```bash
curl "https://api.anthropic.com/v1/memory_stores/$MEMORY_STORE_ID/memory_versions?view=full" \
    -H 'anthropic-version: 2026-10-21' \
    -H 'anthropic-beta: agent-memory-2026-07-22' \
    -H "Authorization: Bearer $ANTHROPIC_API_KEY"
```